An agency's network administrator configured the proxy so that only his agency's Claude for Government accounts work from the office. A week later he notices an employee using a personal Claude account at `claude.ai` from the same network and wonders whether the rule has failed.

The rule is working within its scope. It is a tenant restriction: the proxy injects the `Anthropic-Allowed-Tenant-Ids` header, a list of permitted tenant IDs, and Claude for Government refuses requests that authenticate as any other tenant. That header-based restriction applies only to Claude for Government traffic and does not govern access to `claude.ai`, a separate host used by personal accounts.

The header rule belongs on the Claude for Government domains provided during onboarding and on the agency's custom domain, if it has one. A personal account cannot sign in to Claude for Government in any case.